**Lab exercise: continue a stored session and clear its confirmations**

In this exercise you reuse an existing Claude Managed Agents session (beta, header `managed-agents-2026-04-01`) from Python, give it more work, and approve whatever it asks to do.

**Check the prerequisites.** The script approves every pending tool call. Run it only against a session that has no custom tools and that does not run in a self-hosted sandbox. It also waits for the idle event, so it does not suit an agent with workflow runs open or a session with async tools.

**Resume and approve.** Sessions persist between interactions, so a plain `user.message` resumes one. Set `session_id` to the ID you stored earlier. The stream opens first because it delivers only events emitted after it opens.

```python
with client.beta.sessions.events.stream(session_id) as stream:
    client.beta.sessions.events.send(
        session_id,
        events=[
            {
                "type": "user.message",
                "content": [{"type": "text", "text": "Continue with the remaining files."}],
            },
        ],
    )
    for event in stream:
        if event.type == "session.status_idle" and (stop_reason := event.stop_reason):
            match stop_reason.type:
                case "requires_action":
                    for event_id in stop_reason.event_ids:
                        client.beta.sessions.events.send(
                            session_id,
                            events=[
                                {
                                    "type": "user.tool_confirmation",
                                    "tool_use_id": event_id,
                                    "result": "allow",
                                },
                            ],
                        )
                case "end_turn":
                    break
```

**Review questions.**

1. *Why can the message say "the remaining files" without restating the task?* A session keeps its conversation history until you delete the session.
2. *What does `requires_action` signal?* One or more tool calls need your answer, and `stop_reason.event_ids` lists them. The loop sends one `user.tool_confirmation` per ID.
3. *What ends the loop?* An idle event whose `stop_reason.type` is `end_turn` ends it.
4. *Are the files guaranteed to be present?* They are preserved for only 30 days after the sandbox is created, and a session resumed later starts from a fresh sandbox.